**Q: I've been poking around the Anthropic Python SDK for a while trying to add a Managed Agents credential, and I keep looking for it right next to vaults and sessions. Where does it actually live?**

One level down: credentials are nested under vaults, at the beta resource `client.beta.vaults.credentials`. To add one, call `create(vault_id, **params)`, which sends POST /v1/vaults/{vault_id}/credentials and returns a `BetaManagedAgentsCredential`. To see the credentials in a vault, call `list(vault_id, **params)`, which sends GET /v1/vaults/{vault_id}/credentials and returns `SyncPageCursor[BetaManagedAgentsCredential]`. Both methods take the vault's ID as their first argument, so have it ready before you call them.

```python
# client is your Anthropic Python SDK client
credential = client.beta.vaults.credentials.create(vault_id, **params)
credentials = client.beta.vaults.credentials.list(vault_id, **params)
```